Version pinning protects running sessions in Claude Managed Agents (beta) from edits to their agent. A session, which is one run, pins to a version of the agent configuration at the moment it is created. Any update that changes the agent, such as a reworded prompt or an added tool, produces a new immutable version. Sessions already in progress hold on to their pinned version, so the edit does not break them.